Marta, who maintains a research lab's analysis code, returns from lunch to her VS Code session and finds that her last request never ran. Earlier, a question about extra charges had been sitting on screen.

Claude Code had shown its mid-session Fable usage-credits prompt, which asks whether to continue on a Claude Fable model using usage credits. In Agent SDK applications such as VS Code, and in background, split-pane teammate and Remote Control sessions, that prompt can close at the `dialogExpiry` deadline, five minutes by default. When the deadline passes, Claude Code ends the turn without sending the request, and it keeps the selected model.

Marta is therefore still on Fable, and the prompt returns with her next message on Fable. She should answer it before typing anything else, because sending a message while the prompt is open can end the turn the same way.